**Q: The people who use my MCP server aren't good at writing instructions for Claude, and their results are all over the place. Do I have to teach them all prompt engineering?**

No. Model Context Protocol (MCP) servers have a feature for this, called prompts: pre-written instruction templates that the server defines and clients can use. You, as the server developer, spend the time crafting and testing a really good prompt, and then the server makes it available to anyone who uses it.

Your users get better results without having to become prompt engineering experts themselves. If your server manages documents, for instance, you can refine one prompt for reformatting a document into Markdown, and users only supply the ID of the document they want formatted.